Claude organizations have two artifact browsing settings that differ in what members get to look through. One opens a list of artifacts shared across the organization, and a change to it is logged in the Compliance API activity feed as `artifact_shared_browsing_enabled`. The other lets members see public artifacts, along with their creators, in Explore. Changes to that Explore setting reach the `updates` array of a `ClaudeOrganizationSettingsUpdated` activity as `artifact_public_browsing_enabled`.